**The Billing tab is conditional**

The Billing tab in Claude for Government's tenant admin area leads to the page where tenant administrators monitor billing-account balances and set spend caps on organizations. It is not shown to every tenant. The tab appears in the navigation only when credits apply to the tenant, so a tenant to which credits do not apply has no Billing tab.